Checking only the final SAML assertion mapping, or only the directory, may miss why Claude receives an unexpected email from PingFederate. The value can start in the LDAP source, then pass through the IdP adapter, the adapter contract and the SP connector before it lands in the assertion, and an error at any stage changes what Claude sees. For Enterprise and Console organizations provisioning through SCIM, the remedy is an end-to-end trace of the email attribute across PingFederate's attribute contract layers.